`--color-1` through `--color-6` are the accent colors for data in the stylesheet of the build-dashboard skill. That skill, invoked as `/build-dashboard`, is part of Anthropic's Data Analyst plugin and builds interactive HTML dashboards with charts, filters and tables. The six variables are declared on `:root`, in a group separate from the background, text and status colors.

```css
:root {
    /* Accent colors for data */
    --color-1: #4C72B0;
    --color-2: #DD8452;
    --color-3: #55A868;
    --color-4: #C44E52;
    --color-5: #8172B3;
    --color-6: #937860;
}
```